**Getting a 400 `invalid_request_error` from the advisor tool. Executor is `claude-mythos-5-2`, advisor is `claude-mythos-5-1`. Same family, so what's wrong?**

The advisor's version is the problem. With the advisor tool, which is in beta, the advisor must be at least as capable as the executor, the model that runs your request. A Claude Mythos 5.2 or Claude Fable 5.2 executor accepts only Claude Mythos 5.2 or Claude Fable 5.2 as its advisor. Claude Mythos 5.1 and Claude Fable 5.1 advisors both return a 400 error.

Set `model` in the advisor tool definition to `claude-mythos-5-2` or `claude-fable-5-2`. Do it in new conversations: the change edits `tools`, so sending earlier thinking blocks back afterward fails the prefix check, which catches mid-conversation edits, and by default returns another 400.